**Q: While testing claude-for-msft-365-install, I ran an integrity check on an exported IndexedDB file and got an IDBKEY collation error. So the export is corrupt?**

No. According to the plugin's `verify` skill, both `PRAGMA integrity_check` and `SELECT count(*)` fail on exported IndexedDB files with `no such collation sequence: IDBKEY`. The cause is WebKit's custom collation, its own rule for ordering values, and not corruption. The same failure occurs on the original file that the export came from.

To verify that the export is complete, run this query on both the original and the exported file and compare the results:

```sql
SELECT sum(length(value)) FROM Records;
```